Amazon Bedrock (`bedrock-runtime`) kept Claude Sonnet 4.5 available after November 30, 2026, the day the model was retired on Anthropic-operated platforms such as the Claude API. Its status on Bedrock was deprecated, meaning functional but no longer recommended. The gap exists because Amazon Bedrock is a partner-operated platform with its own retirement schedule, so a model's lifecycle status and dates can differ from Anthropic's. Deprecated models are likely to be less reliable than active ones, and Anthropic advises moving workloads to an active model.